Imagine your last run stored a checkpoint with tree size 40 for your Access Transparency transparency log, a beta feature read through the Compliance API. If today's checkpoint reports 38, the run fails. At 40, its root hash has to be identical to the stored one. At 45, you check an RFC 9162 consistency proof connecting the old size and root hash with the new pair. This three-way comparison is how a verifier proves the log is append-only.